**The `content` array of a browser member result**

The `content` array that answers a member call of the browser use tool (`browser_toolset_20260801`) takes `text`, `image`, and `browser_state` blocks and no other type. The `browser_state` block, which reports tabs, can appear once at most. The Claude API also rejects it on a result that doesn't answer a browser member call.

```json
[
  { "type": "text", "text": "Clicked element ref_5." },
  {
    "type": "browser_state",
    "tabs": [
      { "tab_id": "tab-1", "title": "Documentation", "url": "https://example.com/docs", "active": true }
    ]
  }
]
```